**Q: When my harness falls back to a different Claude model partway through a conversation, what should I change in the request?**

Change as little as possible. Send the same `messages` array to every model in the route, including all `thinking` blocks, even ones the new model cannot read. The Claude API leaves unreadable blocks out itself. Keep the beta header and the `block_binding` request field in place across the switch as well. The request's `model` field is not part of the conversation record that a thinking block's signature covers, so switching models alone never fails the prefix check, which verifies that earlier content is unchanged. One exception applies: for a model that does not accept mid-conversation `role: "system"` messages, such as Claude Sonnet 5, omit those messages from its requests only and keep them in your stored history.